Attestation values on the Security posture page map to three strings in the Activity Feed of Anthropic's Compliance API. Completed becomes `completed`, as does Reviewed on an information-only control. Accepted risk becomes `accepted_risk`, and attested as Failed becomes `control_failed`. An `org_security_control_attestation_updated` activity reports the attestation's value in `status` and the value before the change in `previous_status`. A cleared attestation has no `status`, while an activity whose `action` is `attested` has no `previous_status`.